A client that slices its history at the wrong index may resend the user's last question along with the new one. On a Claude API message thread (beta), nothing filters out the repeat, because the API never matches incoming messages against those it stored. Two outcomes are possible: the question appears twice in the conversation, or the request fails with an error. The safeguard is on your side: limit the `messages` of a continue request to content that is new since the previous response.